Elena plans events, and she uses Claude with a connected planning tool. She keeps jumping between the chat and another browser tab to check what the tool did and to adjust it, and she asks the tool's maker whether that back and forth is necessary.

The feature that removes it is MCP Apps. A connector reaches Claude through an MCP server, built on the Model Context Protocol (MCP), and MCP Apps let that server render interactive UI directly in the Claude conversation. Users can see what a connector is doing and work with it inline, without switching tabs.

Since the server renders the interface, this is something the tool's developers build. Anthropic shipped support for MCP Apps in Claude in 2026, and in the MCP 2026-07-28 spec release MCP Apps ship under a versioned extensions framework.